`toolConfigs` sets other fields of the `tools[]` entry that declares the browser toolset, `browser_toolset_20260801`, in the Anthropic TypeScript SDK's beta helpers. A typical value is `{ cache_control: { type: 'ephemeral' } }`. When the option is unset, no such extra fields are sent. Like the toolset's other options, it is passed to the constructor of your driver, called `MyBrowser` here.

```ts
const browser = new MyBrowser(backend, { toolConfigs: { cache_control: { type: 'ephemeral' } } });
```